A job-hunting coach wants to put a "checked online" badge on replies that used live information about employers. The developer guessed by scanning the text for phrases like "I'll check", which proved unreliable, and then looked in the stream's first event and found no counter.

The Messages API reports the number of web searches near the end of a streamed response. The `message_delta` event holds it at `usage.server_tool_use.web_search_requests`. In Anthropic's web search tool example on Claude Opus 5.6, that event's `usage` object is:

```json
{"input_tokens":10682,"cache_creation_input_tokens":0,"cache_read_input_tokens":0,"output_tokens":510,"server_tool_use":{"web_search_requests":1}}
```

One search was made. The `usage` object in the same example's `message_start` event has no `server_tool_use` field, which explains the empty first look. The badge logic should run when `message_delta` arrives, just ahead of `message_stop`, and show the badge when the count is above zero.